A producer at a sports media company holds two eval reports for a Claude-written match recap feature, and the scores disagree. Nobody remembers whether both came from the same test data, so the developer proposes typing a date into each file name.

The hillclimb eval report has a place for provenance. Its data file, `state.json` (schema v2), accepts an optional `source` object, which `report.html` shows as a grey header bar:

```ts
source?: {
  path:         string,  // relative path of the data dir
  n_files:      number,
  content_sha:  string,  // sha256 over sorted (relpath, file-sha) pairs
  generated_at: string,  // ISO 8601
}
```

With this object filled in, the producer can compare `content_sha` across both reports to check the underlying files and read `generated_at` to see which one is newer. When `source` is absent, the renderer hides the bar.